**Licenses of pypdf, reportlab, pdfplumber and pypdfium2**

pypdf, reportlab, pdfplumber and pypdfium2 are Python libraries used in Anthropic's PDF skill. The license list in the skill's advanced reference, `skills/pdf/REFERENCE.md` in the anthropics/skills repository, assigns each one a license. According to that list, pypdf is under the BSD License, and so is reportlab. It puts pdfplumber under the MIT License. pypdfium2, a Python binding for Chromium's PDF library PDFium, is listed under the Apache/BSD License.